Dana supervises claims intake at a regional insurer. The procedure her team follows runs to dozens of pages, and when a caller's case branches in an unusual direction, new staff flip back and forth trying to work out which step comes next. She has started sketching boxes and arrows on a whiteboard, but the sketch keeps missing branches.

Claude fits this job because it can turn a written procedure document into a visual flowchart. Dana gives Claude the document and describes what she wants to see. Through the conversation, she and Claude map out the decision points, the alternative paths a case can take, and how volume is distributed among those paths. The result is a diagram that shows the whole process in one view, which her team can consult in real time instead of searching through dense text.